**Updating the schedule after a new vault, environment, org or project**

Recreating a vault or environment, or editing the org or project in `sentry-config.json`, leaves a Claude Managed Agents deployment holding the values from its creation. Those values need sending again: the environment ID, `vault_ids` and the first message. In the Sentry triage quickstart, `deploy.py` sends them through `deployments.update`, the call that also re-pins the agent to its latest version. Provided `.env` contains a deployment ID, that script runs after `ant apply` publishes the agent changes, all from one re-run of `./agents/setup.sh`.